**Sending a finished background result along with new answers**

A test run may finish just as Claude asks for the package list. With async tools on the Messages API, the loop needs no separate message for the test outcome. It delivers both `tool_result` blocks together in one `user` message. In Anthropic's Python example the answer to the new call comes first and the test outcome follows, using a helper that adds results to the history:

```python
add_results([*first_results, *late_results])
```

The answers to new calls are the first results. The test outcome is a late result, and ready ones are included whenever the loop answers calls.